**Q: I run a small analytics team and someone told me a trading company saved something like 70 hours a week using AI. Was that the whole company, or one department?**

It was one function. The company is IG Group, a global online trading and financial services firm. According to Anthropic's guide "Claude for the financial industry," IG Group streamlined internal processes across its teams, and its analytics function alone saved 70 hours a week on AI-assisted analytics and query handling. The 70-hour weekly figure thus describes analytics work specifically, while the process streamlining is described as reaching across teams at IG Group.